**Why a poll returns notices older than the time you sent**

A client polling for Anthropic's compliance review notices can receive notices with a `created_at` slightly earlier than the time in its filter. This overlap is intended: it exists so that no notice is missed between polls. The client handles it by matching notices on their `id`. The behavior belongs to the at-or-after filter, `created_at[gte]`, on the List Review Notices endpoint (`GET /v1/compliance/review/notices`) of the Claude API's beta Compliance API.